**Q: Are `description`, `author`, and `version` mandatory in `plugin.json` for the Claude plugin directory, or can I fill them in later?**

Leaving any of the three unset produces only a warning when you select **Validate** in the developer portal. A warning appears in the report, and you can submit without fixing it, though the plugin still has to follow the Anthropic Software Directory Policy. Setting all three in the manifest, `.claude-plugin/plugin.json`, clears the finding.

Two related habits apply to the manifest. Settle the plugin's name before you submit, and raise `version` with every release. If you set `author.name`, it gets checked too: it must use one writing system, and a value that could be mistaken for another publisher is held for a reviewer.